**Q: I've always assumed that accuracy drops the moment you leave Opus at high effort. Is there any measured example of where quality actually starts to fall?**

There is, and the drop came several steps later than that. The Claude Cookbook cost optimization guide (August 9, 2026) ran a Claude API insurance adjudication agent over a ten-claim eval, with two trials per configuration. Opus scored 10/10 in both trials at high, medium and low `effort` (the parameter that scales thinking and tool-use tokens). Sonnet also scored 10/10 twice at high and at medium. The first slip came at Sonnet low effort, which scored 9/10 and 8/10. Those results describe one task and ten claims, so run the same sweep on your own eval to locate your threshold.